**Q: My TypeScript Agent SDK app starts a subagent and then the UI just sits there. Is there a message that tells me how far along it is?**

Yes. While a subagent or background task is running, the TypeScript Agent SDK periodically emits `SDKTaskProgressMessage`, which has `type: "system"` and `subtype: "task_progress"`. Every one carries `task_id`, `description`, and a `usage` object holding `total_tokens`, `tool_uses` and `duration_ms`. The fields `run_id`, `tool_use_id`, `subagent_type`, `last_tool_name` and `summary` are optional, so check for them before displaying them. `run_id` identifies one run of the task and requires Agent SDK v0.3.292 or later.

```typescript
import { query } from "@anthropic-ai/claude-agent-sdk";

for await (const message of query({ prompt: "Audit the test suite" })) {
  if (message.type === "system" && message.subtype === "task_progress") {
    const { total_tokens, tool_uses, duration_ms } = message.usage;
    console.log(message.description, total_tokens, tool_uses, duration_ms);
  }
}
```